**Q: I assumed the Claude browser extension was only for Max subscribers and locked to one model. Is that right?**

No on both counts. Claude in Chrome, the extension that lets Claude read, click, and navigate websites with you, is available on the paid plans: Pro, Max, Ultra, Team, and Enterprise. Subscribers on those plans can use it from the Chrome side panel, from Claude Cowork, and from Claude Code.

It is not tied to a single model either, because Claude in Chrome is available on all public Claude models. One Enterprise condition applies: the side panel runs as a Claude Cowork session only after an owner enables Claude in Chrome and Cowork in the cloud, and it uses the classic experience until then.